Agentic analytics is one of the capabilities of ClickHouse Cloud, the fully managed analytical database. It lets users ask questions in natural language and receive answers, charts and artifacts drawn from live data. Users can also ship agents that their whole team can use. This is done with ClickHouse Agents, the Claude-powered feature built into ClickHouse Cloud.